**Q: I inherited a Claude Console organization last week. API keys are locked out of sensitive Admin API calls by default, so I can tick that item off my security review, right?**

Verify it first. The default does block every API key from sensitive actions such as inviting or removing members, but your organization may not be on the default. Anthropic turned on **Allow API keys to perform sensitive actions** in some organizations to keep existing scripts working, so it can be on without anyone on your side having chosen it.

Open the Security page at https://platform.claude.com/settings/security and look. If it's on, anyone who finds a leaked key can perform those actions. Work out which tools or jobs still depend on it, move them to `org:admin` access tokens where they can use one, and disable it once nothing needs it.